A backup archive from a catering company's server turns up in a storage bucket that was open to anyone. It contains the connector's dial-out credential and the private key for the server's certificate. The installation credential was revoked long ago, so the developer hopes Claude's calls to the order tools are safe.

They may not be. For an MCP tunnel in Claude Enterprise, a connect token, which authenticates the tunnel client's outbound connection, plus a private key is sufficient to impersonate the proxy. Either key works: the certificate authority's (CA's) or the server certificate's. No setup token is needed. With that set, an attacker can run a proxy that Anthropic trusts and read requests, OAuth tokens included, and the TLS session doesn't stop it.

Possible exposure of a private key calls for the tunnel compromise response, not the token leak response.